# How to share an NDA review in Claude Docs and handle comments

Claude Docs lets a legal team share a review and edit it together directly in Claude. Suppose Claude has written a review of a counterparty's non-disclosure agreement (NDA) as a doc, and the deal owner needs to read it.

1. **Give access.** Nobody else can open the doc until you share it. Click **Share** and grant edit access to the people who need it, such as the deal owner.
2. **Let the deal owner ask you questions.** When the review is silent on a situation they care about, they select the relevant text, click **Comment**, uncheck **Send to Claude**, and post. With the box unchecked, the question is for you, the review's author.
3. **Have Claude revise the review.** If the exchange shows that the review needs a change, reply in that thread with **Send to Claude** checked and describe the change. Claude can then edit the doc.

The **Send to Claude** box separates the two kinds of comment: unchecked for a question to the lawyer, checked for an edit request to Claude.

Once you have followed up with Claude and brought the review up to your standards, the process is worth keeping. A skill encodes a workflow so that similar tasks can be run later in the same way. Saving your corrected playbook review as a skill lets Claude apply those steps to the next NDA that arrives.